**Design note: flattening a tool loop for Claude API batch processing**

*Context.* A nightly job asks Claude to review records. Today it runs as an interactive tool loop: Claude requests data through a tool, the application returns the result, and the exchange repeats until the review is done. The proposal is to move this job to batch processing, the discounted asynchronous mode of the Claude API.

*Constraint.* Requests in a batch are single-shot, so a tool loop cannot run mid-batch. To qualify, the job has to be flattened: the application pre-fetches the inputs the tools would have returned and sends them up front in one request. This is possible only for some loops.

*Expected benefit.* In the worked example in Anthropic's cookbook, the flattened batch version ran at roughly half the cost of the interactive configuration.

*Risks.* Flattening is an architecture decision rather than a parameter change, because it alters how the model reasons. In the same cookbook example, the flattened run held its pass rate less firmly. A second uncertainty concerns prompt caching: cache hits inside a concurrent batch are best-effort, so the cost estimate should not assume that every request reads the shared prefix from cache.

*Timing.* Results come back asynchronously within 24 hours. That limit is an expiry and carries no SLA, which suits a job with nobody waiting on it. Any user-facing path stays synchronous.

*Decision rule.* Run both versions against the evaluation and compare cost per completed task before switching.